Tom owns a plant nursery and wants to swap only his logo. He worries he'll be asked about colors and report formats all over again. The brand-style skill in Anthropic's Small Business plugin is written to prevent that. It tells Claude to begin by reading the `## Business context` block, where the owner's business profile is stored. If Brand colors, Logo or Output preference are already there, Claude is to play them back in plain words, as in the skill's example: "Right now your pages use a deep green and cream with your leaf logo, and you get visual pages. What's changing?" The reason given is that an owner updating one thing should not re-answer the rest. When nothing is stored yet, which means a first run, usually inside the `smb-onboard` onboarding skill, Claude skips straight to capturing the brand.